**Which small-business tasks count as ones AI can take on?**

Claude Academy's AI Fluency for Small Businesses course has a category named "AI can handle" for these. It covers standardized responses, documented information and clear, repeatable processes. The course's example is answering FAQs about your hours, your return policy or your service offerings. "AI can handle" is one of three categories in the course's sorting exercise, next to "AI can assist, human decides" and "Human should handle". Even with automated tasks, the course's guidance on Diligence still says to review outputs before they reach customers, be honest about AI's role and offer a clear path to a human.